`trade-study-report`, a skill in the Claude for Manufacturing plugin, ranks design options at Step 3 of its workflow. A trade study scores each option against a set of weighted criteria. For every option, the skill multiplies each criterion's score by that criterion's weight and adds up the products. That sum is the option's weighted total, and the options are ranked by it. The skill works from scores that already exist and does not run engineering analysis of its own.